**Filter and dimension names: the two Claude Enterprise exceptions**

Filter and dimension names and values from the legacy Claude Enterprise reports work as they are in the beta Usage and Cost Analytics API, apart from two changes:

| Legacy reports | Usage and Cost Analytics API |
| --- | --- |
| `user_ids[]` | `actor_ids[]`, with the same tagged `user_...` IDs |
| `product: "claude-tag"` for Claude Tag usage | `product: "claude_tag"` |

The `products[]` filter takes either the hyphenated or the underscored spelling.